**The `--worktree` flag and worktree isolation**

The `--worktree` flag (short form `-w`), added in Claude Code 2.1.49, starts Claude in an isolated git worktree:

```bash
claude --worktree
```

That version also let subagents use `isolation: "worktree"` to work in a temporary git worktree. Claude Code 2.1.50 followed with support for `isolation: worktree` in agent definitions, so agents can declaratively run in isolated git worktrees. It also added the `WorktreeCreate` and `WorktreeRemove` hook events, which enable custom VCS setup and teardown when agent worktree isolation creates or removes worktrees.